**Q: Measuring the real outcome for our Claude-powered coding assistant is too expensive to do on every iteration. Are we allowed to optimize against a cheaper signal, or does that invalidate the whole exercise?**

You can use the cheaper signal, with two obligations. What you describe is a behavioral proxy: a behavior you measure in place of the real outcome because the real one costs too much to check each round.

First, acknowledge the substitution up front, before hill-climbing begins, so everyone knows the per-round score is a stand-in. Second, when the loop of running the eval, changing the app and rerunning has produced a winner, run that winning version on the real eval once at the end. You pay for the expensive check on the winner instead of on every round.